A language-school chatbot on Claude Haiku 5.5 is being split between two Google Cloud projects, and ongoing lessons may land in either. The developer heard that some reasoning is tied to an account and needs to know what "account" means.

Under preserved thinking, thinking blocks (earlier reasoning sent back) from Claude Fable 5.2, Mythos 5.2, Opus 5.6, Sonnet 5.6, Sonnet 5.5, and Haiku 5.5 work only in the account that produced them or a linked one. The definition varies by platform:

- On Claude Models on Google Cloud (Google managed), it is the Google Cloud project.
- On Amazon Bedrock, it is the AWS account.
- On the Claude API, Claude Platform on AWS, Claude Models on Google Cloud (Anthropic managed), and Microsoft Foundry, it is the organization.

In any other account, the API drops those blocks unbilled, and the request still succeeds. Keep sending the full history.